A developer is building a live activity panel for a travel-booking assistant. She wants viewers to watch the agent's destination URL appear character by character as Claude decides where to go in the browser, so she wrote a parser that stitches partial JSON fragments together. During testing, nothing trickles in: each action's arguments show up all at once.

Her parser has no bug. The browser use tool, declared in a Messages API request as `browser_toolset_20260801`, supports whole-input streaming only. The toolset bundles member tools such as `navigate` and `left_click`, and on a streamed request the `input` of each member call is delivered in a single complete `input_json_delta`. She can drop the stitching step for these calls and update the panel once per action. Adding the `fine-grained-tool-streaming-2025-05-14` beta header won't help, because the API rejects it alongside this toolset with an `invalid_request_error`.